**Rendering a web search tool response in a UI**

The block types returned by Claude's built-in web search tool in the Claude API are designed for specific UI rendering:

- Text blocks are rendered as regular content.
- Web search results are displayed at the top, as a list of sources.
- Citations are shown inline with the text, with the source domain, page title, URL and quoted text.

This layout helps users understand how Claude arrived at its answer and makes the sources it used transparent.